**MCP errors reported by `claude plugin validate`**

`claude plugin validate`, in Claude Code v2.1.281 or later, checks a plugin's MCP server entries and treats several findings as errors. One is an entry that Claude Code would drop when it loads the plugin. Another is a `${user_config.KEY}` reference to an option that the manifest doesn't declare under `userConfig`, the key for values the user is prompted for. A third is a remote `url` that isn't a valid absolute URL.